Step 1 of the k12-lesson-differentiation skill, found in Anthropic's GitHub repository anthropics/k12-teacher-skills, tells Claude how to identify the existing lesson it will adapt. In Scenario A the lesson appears earlier in the conversation, so Claude uses it directly and does not ask again. In Scenario B the teacher uploads it, and Claude reads it first; if the file is unreadable, Claude says so and asks for a re-share, never silently fabricating. Scenario B2 covers a URL, which Claude fetches and reads, asking for a paste or upload if the fetch fails. In Scenario C no lesson is present, so Claude asks the subject reference file's clarifying question before proceeding.